Two settings call for two authentication methods when an HTTP client talks to the Claude API directly. In CI, meaning automated continuous integration jobs, the method is Workload Identity Federation. Outside CI, a developer trying requests with `curl` or another HTTP client can reuse the credentials obtained by signing in to the `ant` command-line tool, and that sign-in is done with `ant auth login`.